A bakery owner plays back his three-part ad and hears the presenter's voice change at every cut, although the face is the same. QuickDesign's UGC video pipeline (anthropics/claude-plugins-community repository) describes this failure. Without an audio reference, Seedance 2.0 reference-to-video picks a different voice on each call, and the cuts sound like 2-3 different people. The pipeline therefore treats the `--reference-audio` step as mandatory on multi-segment videos. He extracts the first segment's audio with `quickdesign video extract-audio <seg1.mp4> -o <seg1-audio.mp3>`, then passes it to every later segment:

```bash
quickdesign video generate \
  --provider seedance \
  --reference-image <segN-ref.png> \
  --reference-audio <seg1-audio.mp3> \
  --aspect-ratio 9:16 --duration <Ns> --resolution 1080p \
  --wait -o <segN.mp4> \
  -p '<@Image1 + action + dialogue + no-music + no-subs + 9:16>'
```

Videos with only one segment skip the audio extraction step.